Midway through a session, a data analyst notices that Claude Code's connected tool servers have stopped loading, though she changed nothing. Down the hall, a colleague who maintains an in-house plugin wonders why the author details he wrote for it seem to have no effect.

Claude Code 2.1.326 added an explanation for each case. When an administrator adds `managed-mcp.json` during a session and MCP servers stop loading, a message now explains why. When a malformed `plugin.json` field such as `author` or `homepage` is ignored, a note says so in `/plugin` and in the output of this command:

```bash
claude plugin list
```

The analyst reads the message to learn the cause. The plugin maintainer opens `/plugin` or runs the command, looks for the note about an ignored field, and corrects his `plugin.json`.